Someone can be given a view of the Claude Enterprise security center, which measures settings against Anthropic's configuration best practices, without becoming an Owner. The organization does this by creating a custom role, such as a security auditor, that grants viewing. The feature that makes such custom roles possible is role-based access controls.